**Q: Zoom Windows Meeting SDK: what sits at the top of the object tree, and how deep does it go?**

A: The tree is 4 levels deep, according to the singleton hierarchy guide in the partner-built Zoom plugin (Anthropic's knowledge-work-plugins repository). Level 0 is the set of global factory functions in `zoom_sdk.h`. Those functions lead to five Level 1 services: `IAuthService`, `IMeetingService`, `ISettingService`, `INetworkConnectionHelper` and `ICustomizedUIMgr`. Four of the five have children at Level 2. `INetworkConnectionHelper` is the exception, because it is a leaf, meaning that nothing sits below it. `ICustomizedUIMgr` is the service for Custom UI Mode. From these roots you traverse down to a specific feature, reaching Level 4 at the deepest.